When Claude gets "The user responded: …" after a clarifying question, rather than a list of answers matched to each question, the Claude Agent SDK app set the `response` field in its `AskUserQuestion` reply. That field replaces the per-question list. To keep a typed answer attached to the question it addresses, for example text from an "Other" choice, store it as that question's entry in `answers` and omit `response`. In Python, with `q` as the question:

```python
answers[q["question"]] = "jquery"
```